Viewing workforce management information in Zoom has its own scope among Zoom's classic OAuth scopes. A developer looking for it in the partner-built Zoom plugin from Anthropic's knowledge-work-plugins repository will find it in the file `skills/oauth/references/classic-scopes.md`, under the category heading `workforce_management`. The scope given there for this purpose is `workforce_management:read:admin`.